**Q: Never made a Discord bot before. What do I click to get one ready for Claude Code?**

The Claude Code Discord channel, a research preview plugin that pushes Discord messages into your running session, uses a bot that you create in the Discord Developer Portal:

1. Click **New Application** and name it.
2. In the **Bot** section, create a username.
3. Click **Reset Token** and copy the token.
4. In the bot's settings, scroll to **Privileged Gateway Intents** and enable **Message Content Intent**.

The token is what you later pass to `/discord:configure <token>` in Claude Code. After these steps, you invite the bot to your server through **OAuth2 > URL Generator** and install the plugin with `/plugin install discord@claude-plugins-official`.